**`client.beta.sessions.create` for a coordinator**

`client.beta.sessions.create` starts a Claude Managed Agents (beta) session in the Python SDK. For a coordinator, the agent configured with a `multiagent` roster of specialists, the `agent` argument is a dictionary holding `"type": "agent"` plus the coordinator's `id` and `version`. The call also takes `environment_id` for the environment, `resources` for mounted files, a `title`, and `betas` set to `["managed-agents-2026-04-01"]`.

```python
session = client.beta.sessions.create(
    agent={"type": "agent", "id": coordinator.id, "version": coordinator.version},
    environment_id=env.id,
    resources=resources,
    title="Proposal: Meridian Health",
    betas=["managed-agents-2026-04-01"],
)
```